**Which page to open: a decision guide to the Zoom Video SDK React Native skill**

The partner-built Zoom plugin in the anthropics/knowledge-work-plugins repository contains `zoom-video-sdk-react-native`, a skill for custom mobile video sessions built with `@zoom/react-native-videosdk`. The question a developer has determines where to look in it.

| Question | What the skill says | Where to read more |
|---|---|---|
| In what order do things happen? | init -> listeners -> join -> helpers -> leave -> cleanup | Lifecycle Workflow |
| How is the SDK organized? | As a provider + helper model | SDK Architecture Pattern |
| Where is the JWT generated? | It must stay backend-side | Core Notes in SKILL.md |
| Is there a quick check before or during debugging? | A 5-minute preflight and debugging checklist | RUNBOOK.md |

**If the question is about a feature.** The skill calls the React Native wrapper helper-heavy, with helpers for audio, video, chat, share, recording, transcription and more. In the lifecycle, helpers are the fourth stage, falling after join and before leave.

**If the question is about tokens.** The rule on the JWT (JSON Web Token) is worded as a requirement: generation stays on the backend. The tokenized join flow has its own example, the Session Join Pattern.

**If something is broken.** Beyond RUNBOOK.md, the skill has three troubleshooting pages. Common Issues is the general one, Version Drift takes up the topic of versions, and Deprecated and Contradictions deals with deprecated items and contradictions. The last of these also appears in the skill's main list of references.